Kenji is a designer who writes some front-end code and avoids the terminal when he can. Every tutorial he finds for giving Claude Code extra tools is a list of shell commands, and he has started to think the capability is for command-line users only.

It is available everywhere Claude Code runs. The extra tools come from MCP (Model Context Protocol) servers, and the `claude mcp` CLI commands are just one way to set them up. Every Claude Code surface can connect to MCP servers. In the Claude Code desktop app, Kenji adds a server through the Connectors UI. VS Code can connect to MCP servers as well, and so can cloud sessions.

He should take care with one similar name: the Claude Desktop chat app is a separate app from Claude Code.